Leon builds a tool that summarizes long interview transcripts for a newsroom. When his main model declines and a backup steps in, he wants the backup's reply held to a different length limit than the one on the original request.

On a beta `/v1/messages` request in the Claude API, backups go in the `fallbacks` list, which the server tries when the requested model declines for policy reasons. Each entry (`BetaFallbackParam`) has an optional `max_tokens` field, a number or null. When set, it replaces the request's `max_tokens` for the fallback attempt that uses that entry's `model`. Leaving it out or setting it to `null` makes the attempt use the request's `max_tokens`.

```json
"fallbacks": [
  { "model": "<first substitute>", "max_tokens": 2000 },
  { "model": "<second substitute>" }
]
```

Here the first substitute gets 2000, and the second keeps the request's own limit.